**A locked window doesn't prove the settings are right**

When an MDM profile delivers settings to Claude Desktop on 3P (Claude Desktop running on a third-party inference provider), the configuration window inside the app should be read-only, and admins should confirm that. Windows has a catch: a typo in a value produces the same locked window, so the lock can hide a mistake. To catch one, generate a diagnostic report and go through the values one by one against what was intended. The file to read in that report is `managed-config.txt`.